# A conversations table compared with Managed Agents sessions

The README of Anthropic's assistant-ui quickstart, a spreadsheet analyst built on Claude Managed Agents, remarks that "most chat apps grow a conversations table on day two." The quickstart has no database at all and queries the Managed Agents API for the same information, treating sessions as its store.

| Job that a table would do | What the quickstart uses |
|---|---|
| List conversations | `client.beta.sessions.list()`, filtered by a `metadata` tag to the quickstart's own sessions |
| Identify a thread | the session id, which is the same string as the thread id |
| Load history | `sessions.events.list()`, replayed through the reducer |
| Archive | `sessions.archive()`, from the sidebar dropdown |
| Delete | `sessions.delete()`, from the same dropdown |

Listing is wrapped in a `RemoteThreadListAdapter`, defined in `lib/managed-agents/session-list-adapter.ts`. assistant-ui's `useRemoteThreadListRuntime` shows that session list as the sidebar, while `useExternalStoreRuntime` is handed the messages for the thread.

Those messages come from the reducer, `lib/managed-agents/reducer.ts`, a pure function that folds a session's event log into `ThreadMessageLike[]`. There is one such function for both past and present: history and the live stream go through identical code, so an old conversation cannot look different from a running one.

The design shows its effect after a failure. Kill the server, restart it and reload, and all conversations reappear, since the app never held them. Opening one reconstructs its tool calls, approvals, denials and chart from the log, which leaves nothing that can be stale.